A single external storage entry of an organization is read with GET, changed with POST and deleted with DELETE on /v1/organizations/external_storage/{external_storage_id}. Reading or changing it gives a Go caller an `*anthropic.BetaExternalStorage`, and deleting it gives an `*anthropic.BetaDeletedExternalStorage`. The Anthropic Go SDK names these beta methods `Get`, `Update` and `Delete` on `client.Beta.Organization.ExternalStorage`, and all three need the ID string plus a params struct. Below, `client` is the SDK client and `ctx` is a `context.Context`.

```go
// query is an anthropic.BetaOrganizationExternalStorageGetParams
storage, err := client.Beta.Organization.ExternalStorage.Get(ctx, externalStorageID, query)

// params is an anthropic.BetaOrganizationExternalStorageUpdateParams
updated, err := client.Beta.Organization.ExternalStorage.Update(ctx, externalStorageID, params)

// body is an anthropic.BetaOrganizationExternalStorageDeleteParams
deleted, err := client.Beta.Organization.ExternalStorage.Delete(ctx, externalStorageID, body)
```